Forecasting spend after a migration takes two inputs, the token count and the price of each token. Coming from Claude Sonnet 4, Claude Sonnet 4.5 or Claude Sonnet 4.6, they pull in opposite directions: tokens cost less, but identical text yields about 30 percent more of them. Coming from Claude Haiku 4.5, the same increase of about 30 percent is paired with a higher per-token price. These comparisons describe a move to Claude Sonnet 5.6.